**Q: The small daily automations are nice, but has Anthropic's Travis Bryant run anything large through Claude Cowork?**

His biggest project was account propensity scoring for Anthropic's whole mid-market segment. Bryant, who runs US mid-market go-to-market there, explains that every fiscal year every account in the book needs a score that helps the assigned account executive (AE) prioritize the territory. He says that in his previous companies and roles, work like this ran for hundreds of hours across RevOps (revenue operations), FP&A (financial planning and analysis) and marketing. With Claude Cowork, he says, "I did it in one night." The run covered his 4,000-account list.